An associate counsel is holding a contract that is both large and contains unusual wording, and he can't tell which fact decides who must sign off.

The escalation-flagger skill in Anthropic's commercial-legal plugin (anthropics/claude-for-legal) has Claude check in a fixed order, moving on only after a no. An automatic trigger is an always-escalate item, and fallbacks are the playbook's documented acceptable alternatives.

```
Is the issue an automatic trigger?
  → YES: escalate to [person named for that trigger]
  → NO: continue

Is the contract value above the reviewer's threshold?
  → YES: escalate to whoever has authority at that dollar level
  → NO: continue

Is the term deviation outside all documented fallbacks?
  → YES: escalate to whoever can approve non-standard terms
  → NO: reviewer can approve — no escalation needed
```

If his contract has no trigger but exceeds his threshold, it goes to whoever has authority at that dollar level.